# How to update the post-closing integration tracker with `--update`

The integration-management skill in Anthropic's corporate-legal plugin (claude-for-legal repository) keeps a tracker of the legal work left after an M&A deal closes. Mode 4 (Update) is how that tracker is changed:

```
/corporate-legal:integration-management --update [--deal [code]]
```

There are two routes.

**Route 1: tell Claude what changed.** In a manual update, the attorney states the change, for example: "We got the Salesforce consent. Mark it obtained, assigned to [name], date today." The skill instructs Claude to edit the relevant entry, recalculate any downstream status and show what changed. If the change means that every tier 1 consent (the Required Consents named in the purchase agreement schedule) has now been obtained, Claude is to flag that purchase agreement (PA) obligation as met.

**Route 2: upload a status document.** When a workstream owner or outside counsel sends a written status, the attorney uploads it. Claude is told to read it, pair each described item with a tracker entry using the counterparty name or the workplan item description, and update the status fields. Anything that pairs with no existing entry is flagged, since it may be a new item to add.

**Check the summary.** Either route ends with the same display, which gives the count of updated items, each status change from old to new, and any new flags:

```
Updated [N] items.

Changes:
  CON-003 Salesforce: not_started → obtained
  W-014 Entity rationalization: in_progress → complete

New flags:
  CON-007 [Counterparty]: refused — PA obligation may be unmet. Consider:
  outside counsel review of indemnification claim. ⚠️
```